Dynasty described its relationship with Anthropic through an aviation metaphor on the Claude for Financial Advisors page: "Anthropic is the engine, Dynasty is the plane, and the advisor is always the pilot." The firm said it builds the plane so that advisors can fly it at scale and safely without touching the machinery underneath. It added that it is giving advisors their time back rather than another dashboard.